`limit` and `page` are the two optional request parameters of the Claude Code Analytics API (`/v1/organizations/usage_report/claude_code`). `limit` is an integer giving the number of records per page; it defaults to 20 and goes up to 1000. `page` is a string that carries an opaque cursor token, copied from the `next_page` field of the previous response.

```bash
curl "https://api.anthropic.com/v1/organizations/usage_report/claude_code?\
starting_at=2025-09-08&\
limit=20" \
  -H "anthropic-version: 2026-10-21" \
  -H "x-api-key: $ANTHROPIC_ADMIN_KEY"
```